# Worked example: a sales brief when Notion is not connected

This example follows the instructions of the content-strategy skill in Anthropic's Small Business plugin, which produces a 30-day content brief from sales data. Suppose a retail owner has notion stored as the output preference, but Notion is not connected. The owner asks for a sales brief.

**1. The request is handled in place.** For a direct request like this one, the skill tells Claude to run it and hand back the brief. The owner is not to be routed elsewhere.

**2. The format falls back.** A notion preference would normally produce a Notion page through the connector. Because the connection is missing, the skill has Claude use the visual artifact, an HTML page, and state that the absent connection is why. The same rule covers a canva preference when Canva is not connected.

**3. The owner reviews the brief.** In Step 6, owner approval and iteration, Claude is to present the brief and ask "Does this match your gut?", "Anything to adjust?" and "Ready to feed this to social-content-engine for asset generation?" The last question refers to `social-content-engine`, the skill that turns a brief into a standing calendar and posts.

**4. Changes are worked in.** Suppose the owner wants one product moved from "Push hard" to "Hold steady", two of the brief's categories. The skill says to iterate when that is needed.

**5. Approval produces the final form.** Only once the owner approves does the skill call for the final brief to be returned as structured JSON, ready for downstream tools.